Social-content-engine, a skill in Anthropic's small-business plugin, has a rule for turning a Shopify product description into post copy: "Write the benefit line from the description, not with it." The skill explains that product descriptions are written for a product page and not for a feed. It tells Claude to pull the one concrete thing out of the description and drop the rest.